A support manager and an engineering manager share a budget, and they are arguing about whether an AI in their chat workspace would help only people who write documents. Neither of their teams does much writing.

Anthropic's own account of Claude Tag, its product for tagging @Claude in chat tools like Slack, lists other kinds of work. In an article dated August 28, 2026, Anthropic said that over the previous several months its teams had been using Claude Tag in three such ways: to self-serve data analysis in shared channels, to work through support tickets, and to help find the root cause of tricky bugs. The ticket work lines up with the support manager's queue, and the root-cause work with the engineers' debugging. These are Anthropic's reports about its internal teams as of that date.